A stored ID Token is what a Model Context Protocol (MCP) client holds once an employee has signed in with the enterprise identity provider (IdP). The client gets it from the IdP by presenting an authorization code in a token request. That code arrives by way of the browser, after the client has redirected the browser to the IdP and the user has logged in there. These steps make up the login phase of MCP's Enterprise-Managed Authorization extension.